**policy-monitor on durable policy wording**

The `policy-monitor` skill of the `ai-governance-legal` plugin (anthropics/claude-for-legal) takes the view that AI policy language is unusually prone to becoming outdated. Its reasoning is that the field moves fast and that vague language ages better than specific commitments. When Claude drafts suggested policy text under this skill, it is therefore told to prefer durable wording: "AI-assisted" in place of naming specific models that will change, and "automated or AI-assisted decisions" in place of technical descriptions.